Stopping skills, custom slash commands and plugin commands from running shell commands inline takes a single setting in Claude Code. The option first appeared in release 2.1.91, dated April 2, 2026, and it covers all three of those sources of inline shell execution. The setting is `disableSkillShellExecution`.